**Runbook: Planned Downtime for a Managed Agents Webhook Receiver**

This runbook is for a service that receives Claude Managed Agents webhooks (signed notifications that Anthropic POSTs on resource state changes) and must go offline for a 30-minute database upgrade.

**1. Expect to lose events.** Anthropic tries each event at most three times per endpoint, waiting a jittered, exponentially growing interval of 5 to 120 seconds between tries. That schedule is short next to the outage. When the final try fails, the event is discarded: nothing holds it in a queue, and nothing reports that it went missing.

**2. Do not redirect to a maintenance page.** A `3xx` response disables the endpoint on the spot, and a response that triggers auto-disable is never retried.

**3. Keep the outage short.** The reason `auto-disabled after sustained delivery failures` depends on how long failures run without a break, not on how many pile up. The first `2xx` after the service returns resets that window.

**4. Check the endpoint afterward.** If it was disabled, re-enable it in the Console under Manage -> Webhooks. Events emitted while it was disabled will not be replayed.

**5. Add subscriptions before the release that needs them.** If the upgrade ships a handler for `deployment.paused`, subscribe first. An event reaches only the endpoints subscribed to its type at emission time, and a later subscription brings no backfill.

**6. Reconcile.** Webhooks are not a durable log. A service that must observe every transition should list or fetch the sessions, deployments and other resources it tracks, then correct its records from what the API returns.